**`configLibrary/` before Claude Desktop 4.4212.0**

The files in the `configLibrary/` directory of Claude Desktop on 3P (third-party inference) held the API key unencrypted before version 4.4212.0. The current behavior differs: where the app can use the device's secure storage, the key in these files is encrypted for the OS user account that saved it. Copying the files is not a way to set up another device or user account.